Merely narrowing the one unproved statement in a proof chain does not count as an advance in `/math-proof:siege`, a skill of the math-proof plugin; a replacement has to be strictly simpler. Three other outcomes count as well: proving that missing statement, proving the [GOAL] claim, or adding a PROVED result that covers every object the hypotheses admit while shortening the chain. Nothing else qualifies. Beginning at round ESC_ROUND, the judge checks the previous two rounds against this list, which the skill names the Progress test.